AI can drive innovation in core parts of an investment firm's business "while keeping human judgment at the center of decision making," and Millennium's work with Anthropic demonstrates this, according to one of Millennium's executives. The remark appeared in Anthropic's August 6, 2026, announcement of the Claude-based digital risk analyst. It came from Millennium's Chief Information Officer, Vlad Torgovnik.